Sometimes a participant in Anthropic's Agent SDK workshop (the anthropics/agent-sdk-workshop repository) wants a specialist that the main agent can delegate to, such as a translator, and finds that it isn't among the six sub-agents already provided. The fix is to write a new sub-agent in the workshop's shared library. That library lives in one Python file, `02-breakouts/_shared/subagent_library.py`.